Structs annotated with `#[derive(serde::Deserialize, schemars::JsonSchema)]` appear in two places when calling the Claude API from Rust: as tool inputs for `Tool::for_type` and as reply types for `parse()`. Both uses in the beta Anthropic Rust SDK share one project setup. The dependencies are `anthropic`, `schemars` and `serde`, and the features to enable are `anthropic/schemars` and `serde/derive`. A single command covers all of them:

```bash
cargo add anthropic schemars serde --features anthropic/schemars,serde/derive
```